**Which data providers to connect for investment memos in Claude?**

Set up two connections: Daloopa and S&P Global. Daloopa covers SEC filings and fundamental data. S&P Global covers market intelligence and competitor analysis. Each is added as a connector, the feature that gives Claude access to a financial data provider, and tools from financial partners are listed in the connector library in your Claude settings.

With both connected, Claude can pull company and competitor figures, calculate growth rates and margins, compare performance across peers, and generate a Word memo for investment committee review. This workflow uses capabilities available to Claude Enterprise customers, and the connectors may require existing subscriptions or licenses with the providers.